A freelance developer in Lisbon has been using a Claude plugin to plan a meeting integration and noticed a scenario it doesn't cover. She has no time to write a fix herself this month and wonders whether there is another way to pass the observation along.

The plugin is the partner-built Zoom plugin, kept at `partner-built/zoom-plugin` in the GitHub repository anthropics/knowledge-work-plugins. Its CONTRIBUTING.md file sets the guidelines for contributing to the Zoom Developer Platform Agent Skills and names three routes. A contributor can submit a pull request with improvements, raise an issue on GitHub for bugs, gaps or enhancement ideas, or post feedback and improvement suggestions on the Zoom Developer Forum at devforum.zoom.us. A missing scenario is a gap, so she can open a GitHub issue describing it or raise it on the forum, and neither route requires her to write the fix.